An unprompted Slack post from Claude announcing that a job is done, or a tag from Claude on a thread that has stalled, is expected behavior. Claude is able to start such check-ins itself, so the person who assigned a task may hear back without asking. The capability belongs to Claude Tag, Anthropic's Slack integration, a beta feature for organizations on Team or Enterprise plans.